**Exercise with solution: repair a recipe schema for Claude structured outputs**

**Task.** A Python app sends a hand-written raw schema in `output_config` so that Claude returns recipes as JSON (the feature called JSON outputs). Decide what to do with each requirement.

1. `servings` is an integer with `minimum` 1 and `maximum` 12.
2. `title` has `maxLength` 80.
3. `cook_time` is a duration and `source_link` is a URI.
4. Each `step` may contain `substeps`, which are themselves steps.
5. After a planned move to Pydantic, `nutrition` will be typed `dict[str, float]`.

**Solution.**

Items 1 and 2 use unsupported keywords: `minimum`, `maximum`, `multipleOf`, `minLength` and `maxLength` are all outside what structured outputs support. The Python and TypeScript SDKs strip such constraints and validate them client-side only for Pydantic models and Zod schemas. This raw schema is sent unchanged, so take the keywords out and check the values in the app, or move to Pydantic.

Item 3 is fine. Both `duration` and `uri` are supported string formats, together with `date-time`, `time`, `date`, `email`, `hostname`, `ipv4`, `ipv6` and `uuid`.

Item 4 is recursive, which is unsupported. Flatten the steps into an array. Arrays, objects, strings, integers, numbers, booleans and null are available, as are `enum`, `const`, `anyOf`, `allOf` and `$ref`/`$defs`, but complex array constraints are not.

Item 5 would fail silently. The SDK sends a dictionary field (`z.record()` in Zod behaves the same way) as an object with no keys, and the result is `{}` without an error. The nutrients are known, so name them:

```json
{
  "type": "object",
  "properties": {
    "calories": {"type": "number"},
    "protein_g": {"type": "number"}
  },
  "required": ["calories", "protein_g"],
  "additionalProperties": false
}
```

For unpredictable keys, use an array of `{key, value}` items.